**Zero data retention, HIPAA readiness and token control**

Zero data retention (ZDR) eligibility extends to the Claude Platform control that trades response thoroughness for token efficiency, with the caveat that Covered Models are subject to restrictions. HIPAA readiness eligibility applies to the same control. Model coverage is a separate matter: only select Claude models offer it, among them Claude Fable 5.2 and Claude Sonnet 5.5. The control in question is the `effort` parameter, set as `output_config.effort` in the Messages API.